**I work on the seller side rather than the shopper side. I believe the merchant agent in Anthropic's reference code gets one skill for each area of operations. Is that how it's set up?**

That's correct. In Anthropic's `anthropics/commerce-agents` reference implementation, the merchant agent has five skills, one per operational domain:

- `performance-insights`
- `catalog-listings`
- `inventory-operations`
- `pricing-promotions`
- `marketing-campaigns`

A skill is a set of instructions that loads into the main agent, which already holds the entire history. Anthropic's commerce agents guide, dated September 2, 2026, says the merchant agent splits its instructions the same way the shopping agent does, between a system prompt and skills.